A 700 MB file is too large to upload for use with Claude, since the largest size accepted for one file is 500 MB. A different limit governs the sum of what is stored: an organization gets 1 TB in total, however many files make up that amount. These are the size and storage limits of the Claude Files API, which holds uploads that Messages API requests refer to by ID.